Suppose an Organization Admin on Claude Platform has finished creating a Google Cloud KMS key and would rather run a script than click through the Claude Console. The remaining work for a customer-managed encryption key (CMEK) is to add the key in Claude and attach it to a workspace, and both parts can be scripted through the Admin API. Check the inputs carefully first, since an attached key can't later be removed from the workspace or replaced.